Before adding a second client to a Keycloak realm that accepts workload authorization grants from self-hosted Claude Managed Agents, the administrator finds out how the MCP server handles tokens. If the server doesn't introspect them, the deployment's client is enough. If it does, the realm gets one more client, configured with **Client authentication** turned on and **Standard Token Exchange** turned off. That additional client is the introspection client.